**Can a query-string parameter with no typed setter be attached to a Claude API call from Java? Same question for headers.**

Yes to both. In the Anthropic Java SDK, the builder of a params class such as `MessageCreateParams` has `putAdditionalQueryParam()` and `putAdditionalHeader()` for undocumented parameters:

```java
MessageCreateParams params = MessageCreateParams.builder()
    .maxTokens(1024L)
    .addUserMessage("Hello, Claude")
    .model(Model.CLAUDE_OPUS_5_6)
    .putAdditionalQueryParam("secret_query_param", "42")
    .putAdditionalHeader("Secret-Header", "42")
    .build();
```

To see them later, call `_additionalQueryParams()` or `_additionalHeaders()` on the built object.

Use these methods only with trusted input data. A value passed to them can replace one that the client sets, such as a header, and the SDK can send both values if that name was already set on the builder.